**Q: What would someone see when opening Canopy before picking a project, and how do they switch to one?**

They land on the home dashboard. According to the Canopy build plan in Anthropic's archived `riv2025-long-horizon-coding-agent-demo` repository, this is the landing page when no project is selected. It shows recent projects as cards, issues assigned to the user across all projects, a recent activity feed, and quick stats (total issues, open, resolved this week). If no projects exist, a prominent "Create Project" call to action appears.

Switching happens through the project selector dropdown in the header. It has a search input at the top to filter projects, lists recently viewed projects first, and supports keyboard navigation with the arrow keys and Enter.